To let Claude use just two tools from a remote Model Context Protocol (MCP) server in the Messages API, disable all tools first and re-enable the two by name. The deprecated `mcp-client-2025-04-04` version expressed this as an `allowed_tools` array inside `tool_configuration`. The current beta MCP connector uses a toolset entry in `tools`, here for a server named `example-mcp`:

```json
{
  "type": "mcp_toolset",
  "mcp_server_name": "example-mcp",
  "default_config": {"enabled": false},
  "configs": {"tool1": {"enabled": true}, "tool2": {"enabled": true}}
}
```

Pairing `default_config.enabled: false` with per-tool `configs` is called the allowlist pattern.